**Our agent sessions are short. Would prompt caching give us the big multiples people quote?**

Expect less, because shorter loops re-read less. Anthropic priced recorded token counts with and without caching, each model at its default effort. Average token cost per task without caching, relative to the cached cost:

- Claude Haiku 5.5 on a Claude Managed Agents task set with short sessions: 1.7 times
- Claude Sonnet 5.5 on SWE-bench Pro: 3.1 times
- Claude Opus 5.5 on SWE-bench Pro: 3.3 times
- Claude Sonnet 5.5 in a small bug-report triage agent: 7.3 times

The short-session row is your closest analogue, and caching still cut cost there without touching quality. These are internal, directional measurements, so check your own workload.